Users of Ingrid's trip-planning assistant come back the next day, and her workaround is to paste yesterday's whole exchange into the new prompt. The Claude Agent SDK for TypeScript can resume a session instead. If her app saves transcripts through a session store, she passes that store to `query()` together with the earlier session's ID in the `resume` option:

```typescript
for await (const message of query({
  prompt: 'Continue where we left off',
  options: {
    sessionStore: store,
    resume: 'previous-session-id',
  },
})) {
  // ...
}
```

Here `query` comes from `@anthropic-ai/claude-agent-sdk`, and `store` is an instance of `S3SessionStore`, `RedisSessionStore` or `PostgresSessionStore`. All three reference adapters support resume the same way, so this call looks identical whichever backend Ingrid picks. The adapters are copied from `examples/session-stores/` into her project; they aren't published to npm or maintained as production code.